**Continuing an interrupted turn in Claude Code**

A Claude Code session can end mid-turn, while Claude is still working on a prompt. Four environment variables govern what happens when such a session resumes.

The switch is `CLAUDE_CODE_RESUME_INTERRUPTED_TURN`. With the value `1`, Claude Code resumes automatically if the previous session stopped mid-turn. SDK mode uses it so that the model carries on without the SDK having to send the prompt again. Unsetting the variable or setting it to `0` turns the behavior off in SDK mode.

Age is the second question. `CLAUDE_CODE_RESUME_INTERRUPTED_TURN_MAX_AGE_MS`, available from v2.1.211, is the greatest age in milliseconds that the last transcript message may have for the turn to be continued. It suits scripts that restart long-running agents, because it keeps Claude from acting on a stale prompt.

| Value | Age limit |
|---|---|
| Positive number | That many milliseconds |
| Unset or `0` | None for most turns; six hours for a turn that ended in an API error |
| Negative or non-numeric | One hour |

The third variable, `CLAUDE_CODE_RESUME_PROMPT`, replaces the continuation message. Claude Code sends this message when it continues an interrupted turn instead of resending the turn's prompt, and also when a deferred tool call is resumed with `-p`. The default text is `Continue from where you left off.`, and an empty string selects that default.

Tool calls that were in progress can be dropped before the turn continues. Setting `CLAUDE_CODE_RESUME_SHOWS_CUT_OFF_CALLS=1` (v2.1.309 or later) keeps them in the turn, marked as cut off. Some calls can still be dropped even then, such as calls to subagents, skills, workflows, and tools that wait on a person.